Claude has just drafted a background document for Sofia, who is building a marketplace for secondhand furniture. It reads well, and she is about to close the window. The draft leaves out her launch timeline, though, and it sits among several chat messages.

The builder brief exercise in Claude Academy's "AI Fluency for builders" course has more steps after the first draft. A builder brief is a reusable context document given to AI at the start of any project. Once Claude or another AI assistant drafts it, the builder reviews it together with the AI, adds anything missing, and requests a format that is easy to copy and reuse. Sofia checks the draft with Claude, adds the timeline as a constraint, and asks for a version that she can paste into future sessions. The result is her builder brief for the course.